Only the first sentence of each answer shows up in a drone survey planner's chat window. The code prints the first content block and stops, so pilots see "Let me check the approach" and never the flight plan.

The planner uses the advisor tool (Messages API, beta header `advisor-tool-2026-03-01`), in which an executor model consults an advisor model mid-response. The assistant's `content` can then hold executor `text`, a `server_tool_use` block named `advisor`, an `advisor_tool_result` whose `tool_use_id` matches that block's `id`, and further executor `text`. With Claude Opus 4.8 as advisor, it looks like this:

```json
[
  {"type": "text", "text": "Let me check the approach."},
  {"type": "server_tool_use", "id": "srvtoolu_abc123", "name": "advisor", "input": {}},
  {"type": "advisor_tool_result", "tool_use_id": "srvtoolu_abc123",
   "content": {"type": "advisor_result", "text": "Fly the ridge first..."}},
  {"type": "text", "text": "Here's the flight plan..."}
]
```

The fix is to loop over all blocks and display every `text` block.